During code review at a company that builds warehouse inventory software, a reviewer blocks a pull request. The change logs an identifier from each Claude response through an attribute whose name starts with an underscore, and the reviewer assumes that this is an internal detail that application code should not touch.

The attribute is `_request_id`, and in the Anthropic Python SDK it is a public property despite the underscore prefix. Every response object exposes it, with the value taken from the `request-id` header, so the logging line can stay as written.

```python
import anthropic

client = anthropic.Anthropic()
message = client.messages.create(
    model="claude-opus-5-6",
    max_tokens=1024,
    messages=[{"role": "user", "content": "Summarize: 40 pallets received, 12 shipped."}],
)
print(message._request_id)
```

Logging it is the recommended practice, since this ID is what to record for reporting a failure to Anthropic.